Beth runs a pest control firm and wants her rules for accepting jobs written in one tidy place. The speed-to-lead skill in Anthropic's Small Business plugin supplies a template for these qualification criteria:

```
## Qualification criteria — <owner or business>
Built:   <date>  ·  From: <n> closed-won deals, <n> customers
Updated: <date> — <what changed>

Takes on:
  Services:  <list>
  Customer:  <type and size>
  Geography: <radius or area>
  Deal size: <floor, if any>

Does not take on:
  <list — this matters as much as the positive criteria>

Hot signals, beyond the defaults:
  <owner-specific — e.g. "any mention of the Riverside district">

Refer out to:
  <names or firms for common out-of-scope requests>
```

The Built line records the date and how many closed-won deals and customers were used, and the Updated line says what changed. According to the skill, the "does not take on" and "refer out" sections do most of the work, turning a dead-end inquiry into a thirty-second answer that builds reputation. Beth should fill those two with care.